**Q: I'm new to this. If Claude finds a brand's Facebook page by searching the web and adds it to QuickDesign Spy Brands, surely QuickDesign checks that it's the correct page?**

It doesn't. QuickDesign's backend (the BFF) does not validate that the Facebook page passed to `quickdesign spy add` belongs to the brand you wanted, so a page found by web search may be the wrong one. For that reason the QuickDesign skill tells Claude to show the result before continuing:

```
✓ Registered "<page name>" (id=<uuid>, slug=<slug>, category=<llm-pick>)
   First ads:
   - "<ad 1 title>"
   - "<ad 2 title>"
```

If the page name or the first ad titles obviously don't match what you asked for, Claude should flag it immediately. There is no `spy remove` command yet, so a wrong entry in the Spy Brands competitor ad library needs manual cleanup.